**Reading a similarity score between -1 and 1**

Suppose a vector database compares two text embeddings and reports a number on a scale that runs from -1 up to 1. A result near the top means the texts are highly similar, and a result near the bottom means they are very different. A value of 0 says the vectors are perpendicular and have no relationship. The metric with this scale is cosine similarity, which the retrieval-augmented generation (RAG) pipeline in Claude Academy's "Building with the Claude API" course relies on to choose context for Claude.